**Can Claude actually run code through the Messages API, or does it only write it?**

I'm new to the Claude API. I know Claude can write Python, but can it also run that Python and tell me the result?

**Answer:** Yes, with code execution, a tool in the Messages API. The tool gives Claude a container on Anthropic's side. Claude writes Python, runs it in that container, and answers from what the code prints. The reply you receive therefore rests on the output of code that actually ran. You turn the tool on with one entry in the request's `tools` list, shown here in Python:

```python
TOOLS = [{"type": "code_execution_20260120", "name": "code_execution"}]
```

The request then passes that list as `tools=TOOLS`.